**Q: We were given a latency target for our Claude API service and measured a paid option. What do I say about each finalist configuration?**

Your two finalists are the best result at no more than today's cost and the best within the cost limit. Describe each with seconds, quality, cost per task and how many runs stand behind it. Under each, list what every kept change contributes.

Because a target was given, state for both results whether they meet it. That can settle the decision: the no-extra-cost result might already reach the target, or only the paid one might. It's also possible for a single configuration to be both the best at today's cost and the best within the limit. In that case, say so directly rather than presenting a second option that doesn't exist.